An integration that reads a Zoom Phone group's policy, changes that policy, or reads the group's phone settings calls three endpoints with three distinct granular OAuth scopes. Policy details come with `phone:read:group_policy`, a policy update with `phone:update:group_policy`, and the phone settings lookup with `phone:read:group_setting`; each one ends in `:admin` or `:master`. These mappings make up the Zoom Phone Groups APIs entry in `skills/oauth/references/granular-scopes.md`, a file of the partner-built Zoom plugin in anthropics/knowledge-work-plugins.